An on-call engineer at a ride-pooling startup opens a trace for a slow trip-summary page. Database work and template rendering account for little of the time, and the PHP service's calls to Claude aren't measured at all.

The Anthropic PHP SDK supports OpenTelemetry tracing. For each request it sends, it emits a span, the timed record of one operation within a trace. There is one condition: the application must have registered an OpenTelemetry tracer provider. Once that registration is in place, the existing call code stays as it is:

```php
use Anthropic\Messages\Model;

$message = $client->messages->create(
    maxTokens: 1024,
    messages: [['role' => 'user', 'content' => 'Summarize this trip']],
    model: Model::CLAUDE_OPUS_5_6,
);
```

The engineer's next steps are to register the provider in the service and to send the resulting spans to the startup's observability platform.